# How to create a plugin and work with its versions in Go

These steps use the beta organization plugin methods of the Anthropic Go SDK. The variable `client` is an SDK client that you have already set up, and each `...Params` variable holds the type named in its step.

**1. Create the plugin, or find an existing one.** Call `client.Beta.Organization.Plugins.New` with an `anthropic.BetaOrganizationPluginNewParams` value. It posts to /v1/organizations/plugins and yields `*anthropic.BetaPlugin`. To see which plugins already exist, call `Plugins.List` with `anthropic.BetaOrganizationPluginListParams`, which issues GET on that path and yields `*pagination.PageCursor[anthropic.BetaPlugin]`.

**2. Add a version.** Pass the plugin ID and an `anthropic.BetaOrganizationPluginVersionNewParams` value. The request is POST /v1/organizations/plugins/{plugin_id}/versions, and the result is `*anthropic.BetaPluginVersion`.

```go
v, err := client.Beta.Organization.Plugins.Versions.New(ctx, pluginID, versionNewParams)
```

**3. List the versions.** `Versions.List` also takes the plugin ID, followed by `anthropic.BetaOrganizationPluginVersionListParams`. It sends GET to the path from step 2 and returns `*pagination.PageCursor[anthropic.BetaPluginVersion]`.

**4. Fetch one version.** The positional string changes at this point. `Versions.Get` expects the version, not the plugin ID, plus `anthropic.BetaOrganizationPluginVersionGetParams`. It calls GET /v1/organizations/plugins/{plugin_id}/versions/{version} and returns `*anthropic.BetaPluginVersion`.

**5. Download that version's content.** `Versions.Download` likewise takes the version as its string, with `anthropic.BetaOrganizationPluginVersionDownloadParams`. The request goes to GET /v1/organizations/plugins/{plugin_id}/versions/{version}/content. You receive a raw `*http.Response` instead of a typed struct, so you read the body yourself.

```go
resp, err := client.Beta.Organization.Plugins.Versions.Download(ctx, version, downloadParams)
if err != nil {
	return err
}
defer resp.Body.Close()
content, err := io.ReadAll(resp.Body)
```